**A Variance review project in Claude**

Variance review is an example Claude project (a place for reusable files and instructions) built for monthly variance commentary. It holds a commentary template, an account mapping, last month's approved commentary as an example of the team's format, and the budget-vs-actuals export. A sample file set:

- `commentary-template.docx`
- `account-mapping.xlsx`
- `february-commentary-approved.docx`
- `march-budget-vs-actuals.xlsx`

After each close, add that month's export along with its transaction detail. Start new chats about variance commentary inside this project.